National rules on patent annuities differ, so each jurisdiction's schedule has to be confirmed separately. The typical pattern for EPO and national patents is a yearly payment that runs either from the filing date or from entry into the national phase. Both the pattern and the warning are stated in the portfolio skill (`/ip-legal:portfolio`) of the ip-legal plugin in Anthropic's claude-for-legal repository.